When a Claude API request that manages tools mid-conversation returns status 400, check two things. First, look for a tool name that now points to a different type of tool than before; pick a fresh name for the new type. Second, see whether all tools are deferred with `defer_loading: true`. That arrangement passes only if two conditions hold together: `messages` contains a `tool_addition` block, and the request carries the beta header for tool changes by value, `inline-tools-2026-09-15`. Either condition without the other still produces the 400.